March 8, 2027 at 11:59 pm PT is the last moment for subscribers on Claude Max or Ultra, and for premium seat holders on Team or legacy seat-based Enterprise plans, to reclaim spent Fable usage through the Claude Fable 5.2 launch offer. Anything still unused after that time lapses. A subscriber who wants to confirm the deadline can open Settings > Usage, where the date appears beside each of the items it governs: the one to three Fable limit resets that the account received.